Deleting a memory store and reading a session show the two kinds of Claude API restriction on Claude Managed Agents (beta) cloud sandboxes with `limited` networking. A delete call from the sandbox fails with a key from the session's organization (the one that runs the session) and also with a key from another Claude organization. Reading a session is not affected when the key comes from the session's organization, but it fails with another organization's key.